**Q: Weird one: when our developers launch the Anthropic app from our identity provider, they land on claude.ai instead of Console. Did I misconfigure something?**

This is a known limitation if your Claude Console organization shares single sign-on (SSO) settings with a Team or Enterprise plan organization. IdP-initiated login, which starts from the Identity Provider (IdP), is not currently supported for Console in that arrangement, and users who try it are redirected to claude.ai.

The workaround, if your IdP allows it, is to create a bookmark called "Claude Console" that links to:

```
platform.claude.com/login?sso=true
```

That link sends users to Console for SP-initiated login, where the sign-in begins at the service provider (Console) instead of at the IdP.